**Train/test mean agreement**

Train/test mean agreement is a sanity check run immediately after the baseline, the eval run of the unmodified Claude-powered app. It compares the average score on train (cases the analyzer will read to propose changes) with the average on test (cases it never opens). The two should match within noise. If they do not, the split is re-drawn before round 1 of hill-climbing begins. After the split has been chosen, it is fixed and stays unchanged for the rest of the loop.